**CSS pixels or raw pixels in a Zoom Layers app**

Whether a Zoom Layers API coordinate means a CSS pixel or a raw pixel depends on the rendering mode. Raw pixels measured against `renderTarget`, together with off-screen rendering (OSR) in the Chromium Embedded Framework (CEF), identify Camera Mode. CSS pixels, with on-screen rendering in a standard WebView, identify Immersive Mode. The Zoom plugin's Layers API reference records this split in browser engine, rendering and coordinate space for the Zoom Apps SDK.